To tune which issues get flagged on their pull requests, teams using Anthropic's Claude Ship write a `REVIEW.md` file. A separate setting, chosen per repo, picks the review level from quick, standard or deep. Both controls belong to Code Review, the Claude Ship agent that looks for bugs that can break production in GitHub pull requests.